The spreadsheet balances and the formulas are right, but a buy-side analyst still worries that her target price might not make sense in the real market. She wants to know what Claude is told to test once the arithmetic is done.

In Anthropic's anthropics/financial-services repository, Task 3 (Valuation Analysis) of the initiating-coverage skill instructs Claude to always perform seven sanity checks. The historical multiple check compares the result with the company's past trading range. Peer comparison tests any premium or discount against fundamentals. Implied growth asks what the current price assumes. Market cap reasonableness weighs total value against company size and peers. The terminal value check looks at that value's share of enterprise value. WACC reasonableness tests the weighted average cost of capital, the discount rate, against typical ranges. Implied returns asks whether the 12-month return fits the rating.